**Q: How many routes are there for getting skills into a Managed Agents session? The `skills` array is the only one I've found.**

There's a second route through your code base. In Claude Managed Agents (beta), you can list skills in the agent's `skills` array (`Skills` in C# and Go), or you can mount a `github_repository` resource on the session. With a mount, the repository's root `.claude/skills` directory is scanned at session start, and each skill found is made available to the agent. Nothing has to be uploaded, and the array needs no entry for them.

This discovery runs in cloud sandboxes. Repository skills are agent instructions that load with no review, so use this route only with a repository you trust.